An online plant nursery's agent turns supplier sheets into a product CSV, and the review rounds wander with no clear progress. The checklist it is judged by has two lines: "data looks good" and "file is tidy."

The checklist is the problem. In Claude Managed Agents (beta, `managed-agents-2026-04-01`), an outcome's rubric is Markdown, and a separate grader scores each criterion independently. Vague criteria such as "data looks good" produce noisy loops. Explicit, gradeable ones such as "CSV has a numeric `price` column" are the right style, because each can be judged on its own.

```python
RUBRIC_MD = """
- CSV has a numeric `price` column
- Every row has a non-empty `latin_name`
- No `sku` value appears twice
- `pot_size_cm` contains whole numbers only
"""
```

In Python, pass it in the `user.define_outcome` event as `"rubric": {"type": "text", "content": RUBRIC_MD}`.